Before letting her team rely on an automated contract check, a general counsel asks what happens between handing over the document and getting a memo back. The dpa-review skill in the privacy-legal plugin (anthropics/claude-for-legal) lays out five steps for Claude. First, load the DPA playbook from `~/.claude/plugins/config/claude-for-legal/privacy-legal/CLAUDE.md`; if that file still holds placeholders, stop and prompt setup. Second, get the Data Processing Agreement and determine the direction, meaning whether the organization is processor (a customer's DPA) or controller (a vendor's), asking if it is ambiguous. Third, review it term by term against the appropriate playbook row. Fourth, run a privacy policy consistency check. Fifth, output a review memo with redlines, saved per house style. A lawyer then reviews, verifies and decides.